One or two top picks per category, across five categories, is what a user gets back when Claude scans a project for useful Claude Code automations. The five kinds of automation considered are MCP servers, skills, hooks, subagents and slash commands, and the picks depend on the codebase that was scanned. This behavior comes from the skill in the Claude Code Setup plugin, found at `plugins/claude-code-setup` in anthropics/claude-plugins-official on GitHub.